Claude Code can coordinate a large number of subagents, each an agent with a separate context window, from a script that runs them in the background. What comes back is one consolidated result. Such a script is known as a dynamic workflow, and the built-in tool that Claude calls to run it is named `Workflow`.